Java, PHP, and Rust developers who can't see restriction or ban data (`enforcement_status` and `enforcement_actions`) on Claude API user profiles should check whether their calls go through the SDK's beta namespace. In certain releases it sets a user profiles beta in `anthropic-beta` unprompted, which drops those fields. The swaps are:

* **Java:** `client.beta().userProfiles()` becomes `client.userProfiles()`.
* **PHP:** `$client->beta->userProfiles` becomes `$client->userProfiles`.
* **Rust:** `client.beta().user_profiles()` becomes `client.user_profiles()`.